**Which `anthropic-*` headers does Retrieve a Memory accept?**

Three are defined for this beta Claude API endpoint, and each is marked optional. `anthropic-version` is a string, `anthropic-beta` is an array of `AnthropicBeta` values, and `anthropic-workspace-id` is a string. Anthropic's example requests for `GET /v1/memory_stores/{memory_store_id}/memories/{memory_id}` all send the first two, as `anthropic-version: 2026-10-21` and `anthropic-beta: agent-memory-2026-07-22`. The third shows up in the example for Claude Platform on AWS, where `anthropic-workspace-id` is set to `$ANTHROPIC_AWS_WORKSPACE_ID`. The example against `api.anthropic.com` omits it, and the Google Cloud (Anthropic managed) example puts the workspace ID in the URL.